**Glossary: the identifiers in an AKS federation setup for the Claude API**

Pods on Azure Kubernetes Service (AKS) that use Entra Workload Identity present a Microsoft Entra token to Anthropic, and a *federation rule* decides whether that token can be exchanged. Several similar-looking IDs are involved.

**`<APP_ID>`**: the client ID (a GUID) of the app registration that represents the Claude API audience. It is used twice. The scope `api://<APP_ID>/.default` asks Entra for a token addressed to that audience, and for v2.0 tokens the same GUID is the rule's `match.audience`. Copy the rule value from the exact `aud` claim of a decoded token.

**`AZURE_CLIENT_ID`**: the managed identity's client ID, injected into the pod by the workload identity webhook. It identifies the caller and is sent as `client_id` in the Entra token request. It and `<APP_ID>` are never interchangeable, in either direction.

**`oid`**: the managed identity's object ID, matched under `match.claims`.

**`tid`**: the Entra tenant ID, also matched under `match.claims`.

**`fdis_...`, `svac_...`, `wrkspc_...`**: Anthropic IDs for the federation issuer, the service account that the rule targets, and the workspace.

All of them except `AZURE_CLIENT_ID` meet in the rule:

```json
{
  "name": "azure-inference-worker",
  "issuer_id": "fdis_...",
  "match": {
    "audience": "<APP_ID>",
    "claims": {
      "oid": "9f8e7d6c-1a2b-3c4d-5e6f-...",
      "tid": "<TENANT_ID>"
    }
  },
  "target": {
    "type": "service_account",
    "service_account_id": "svac_..."
  },
  "workspace_id": "wrkspc_...",
  "oauth_scope": "workspace:developer",
  "token_lifetime_seconds": 600
}
```

The last two fields are settings, not identifiers. This example uses the OAuth scope `workspace:developer`. The `600` in `token_lifetime_seconds` is the lifetime of the Anthropic access token that the exchange returns, which the Anthropic SDK refreshes. It has no bearing on how long the Entra token lives.